**I'm new to this. I asked a Claude agent to build a spreadsheet as an outcome. Where does the file actually get saved?**

In a Claude Managed Agents (beta) outcome session, meaning one where the agent iterates against a rubric you sent in `user.define_outcome`, the agent writes its deliverables to `/mnt/session/outputs/`. A requested `.xlsx` model would be written to that directory. After the session goes idle, you fetch the files through the Files API with `scope_id` set to the session's ID.

There is one condition to check first: self-hosted sandboxes have no `/mnt/session/outputs/` directory. If your session runs on a self-hosted sandbox, don't write instructions or client code that expect deliverables at that path.